**Homebrew and WinGet as alternative Claude Code installers**

Homebrew installs Claude Code on macOS, and WinGet installs it on Windows:

```bash
brew install --cask claude-code
```

```powershell
winget install Anthropic.ClaudeCode
```

They are the fallback when the install URL returns something other than the install script because of network issues, regional routing or a temporary service disruption. The other option is to wait a few minutes and rerun the original command, since the problem is often temporary. One tradeoff applies: a Homebrew or WinGet install doesn't update itself by default, whereas a native install does.